Two products at a small agency, a grant-writing helper and a press-release drafter, run their agents in different workspaces, and one server receives the state-change notices for both. The developer has been keeping a hand-edited table to work out which product a notice belongs to.

Claude Managed Agents webhooks already carry that information. For a session event, the `data` object of the payload holds five fields: `type` (the event type, such as `session.status_idled`), `session_id`, `organization_id`, `workspace_id`, and a deprecated `id`.

```json
"data": {
  "type": "session.status_idled",
  "id": "session_01XYZ...",
  "session_id": "session_01XYZ...",
  "organization_id": "8a3d2f1e-...",
  "workspace_id": "c7b0e4d9-..."
}
```

The server can route on `workspace_id` to pick the product, branch on `type`, and look the session up by `session_id`, leaving the deprecated `id` alone. Session content is not included, because payloads carry only the event type and resource IDs. The current state comes from fetching the session.